During a company-wide inventory day, dozens of teams ask Claude in Slack to query a gateway and several cloud accounts. Wen, the on-call engineer, starts seeing some of those requests fail with HTTP 503 and wonders whether splitting traffic across more connections would help.

One limit to check is in Claude Tag's Federated agent access, where Claude signs in to gateways, AWS roles, Google Cloud identities, and authorization servers with identity tokens. An organization's agents can request 1,000 tokens at once, then 200 a minute (current behavior, may change). Past that, a request that needs a new token can fail with HTTP 503.

The count runs across all of the organization's federated connections, so adding or splitting connections gives no extra room. Wen can ask teams to spread out their heavy work so that new token requests stay within 200 a minute after the first 1,000.